A game studio's release bot builds for several consoles, and each build takes minutes. The developer plans to add a "message the producer" tool midway through a conversation, once the first build starts, and hasn't told Claude when to use it.

Both choices need changing. The bot uses async tools on the Claude Messages API, where slow calls are answered with `status: "running"` and Claude calls a `wait` tool when it has nothing else to do or say. A tool that sends the user a message, such as `send_to_user`, belongs in `tools` on the first request, exactly as the wait tool does.

The system prompt supplies the rule. It tells Claude to use the messaging tool when it reports on one build before waiting for another, and to reply in ordinary text when no call is running. Without the tool, some models can return that report as an empty `thinking` block.